# Two vantage points on a Managed Agents session

A Managed Agents session involves work in two places: processes that you operate, and the Claude API. OpenTelemetry support follows that division. *SDK tracing* is the Anthropic SDK emitting spans in your process. *API tracing* reports on what happens inside the Claude API. A span is the record of one operation in a trace.

From the API's vantage point, the visible things are the session and the agent's work within it. Model requests fall here, as do the tools that the API executes. From the SDK's vantage point, the visible things are the requests your code sends and, in certain languages, the tools that run on your side.

Those languages are Python, TypeScript, and Go, and two components in their SDKs produce tool spans:

- **The session tool runner.** Every tool that it runs is traced, on top of the usual request spans.
- **The environment worker.** In a self-hosted sandbox, your own sandbox runs the tools, so their spans originate in the SDK rather than the API. The worker emits a span per tool run and per request sent, and groups them under one `anthropic.environment.work` span for each work item.

A single question usually identifies where a tool span comes from: which side executed the tool? If the API did, look in API tracing. If a session tool runner or environment worker in Python, TypeScript, or Go did, look in SDK tracing.

The two views connect. When an environment worker sends a tool result, the API span for that request nests under its SDK span.

Model choice plays no part in whether SDK tracing works, since it's available on every Claude model. Platform does matter: SDK tracing for Managed Agents is supported on the Claude API, Claude Platform on AWS, and Claude Models on Google Cloud (Anthropic managed).